The Claude LTI is an integration that can be set up in Canvas by Instructure. It belongs to Claude for Education, Anthropic's offering for universities. The Claude Help Center covers the setup in an article named "Set up the Claude LTI in Canvas by Instructure", which is one of four articles in its Claude for Education collection.